Jobs at a sheet-music transcription service go to different models by difficulty: `claude-haiku-5-5` for simple melodies, `claude-sonnet-5-6` for piano parts, `claude-opus-4-8` for full scores. All the audio tooling runs on the company's own servers. An engineer adds a per-model column to the router's config to mark which routes are stable and which are preview.

One global flag would do. The servers run prebuilt self-hosted workers of Claude Managed Agents, the CLI and SDK programs that claim sessions and execute tool calls in-house. These workers are in beta on every model: the Managed Agents API is listed as Beta for "All models", on the Claude API and on Claude Platform on AWS. No choice of model makes a route non-beta. The engineer should mark all three routes as beta and make sure each one uses the `managed-agents-2026-04-01` header.